**Python SDK, Claude Managed Agents: how do I cap a session at $25?**

Pass a `budget` object when you create the session through the beta sessions API:

```python
session = client.beta.sessions.create(
    agent=AGENT_ID,
    environment_id=ENVIRONMENT_ID,
    budget={
        "type": "limit",
        "max_list_cost": {"amount": "2500", "currency": "USD"},
    },
)
```

Here `AGENT_ID` and `ENVIRONMENT_ID` identify an agent and an environment that you created earlier. The `type` field has one value, `"limit"`. The amount is given in cents, so `"2500"` means $25.00. The name `max_list_cost` refers to list cost, which is the session's consumption priced at public list rates. When that total reaches $25.00, the platform stops issuing new model requests for the session.